Expect up to about an hour between changing a Claude workspace's limits through the Rate Limits API and seeing them enforced. Once active, the smaller of the workspace override and the organization-level limit is the one that counts. Each update covers a single rate limit group, identified by the top-level `id` on that group's entry in the organization listing; don't use the `id` beginning with `rlg_` found under `group`. You pass the top-level value as `rate_limit_id` to the Set Workspace Rate Limits endpoint, which both sets and clears overrides and isn't available on Claude Platform on AWS.